After a routine dependency update, the editor shows different type hints on a donation platform's Claude calls. The PHP code, which drafts thank-you letters, still runs. The developer is puzzled all the same: the major version number of the Anthropic PHP SDK didn't change, so why did the documented types?

The SDK's versioning policy allows this. The `anthropic-ai/sdk` package follows SemVer (Semantic Versioning) conventions, and it considers improvements to its PHPDoc type definitions to be non-breaking changes. PHPDoc types are written in comments and are non-runtime definitions, so an improved one can arrive without a new major version.

For the donation platform, a refined annotation is therefore no sign that the policy was broken. The developer reviews the updated hints and adjusts the project's own annotations where they no longer agree.